**Q: I've used plenty of MCP plugins and want the exact names. What are FullEnrich's enrichment and export tools, and how many tools does it have overall?**

The FullEnrich plugin in the Claude marketplace lists 13 MCP (Model Context Protocol) tools. Six of them cover enrichment and export.

The enrichment tools are `enrich_bulk`, `enrich_search_contact` and `get_enrichment_results`. The export tools are `export_contacts`, `export_companies` and `export_enrichment_results`.

The remaining seven are three search tools (`search_people`, `search_companies`, `search_contact_by_email`), three list tools (`list_industries`, `list_seniorities`, `list_functions_subfunctions`) and `get_credits`, which returns the credit balance. Enrichment adds work emails and phone numbers to selected contacts, and results export as CSV or JSON. FullEnrich says enrichment and search exports consume credits.